**How to require API keys for Claude Console sign-ins to Claude Code**

Claude Code v2.1.242 and later can sign a developer in to a Claude Console organization without creating an API key. An admin who wants every Console sign-in to use a key can switch that route off for the organization. The change requires the Admin role in that Console organization.

**1. Prepare Claude Code users.** On the organization's Security page, confirm that **Allow creating new API keys** is on. Give every developer a role that can create API keys. Developers need both the setting and the role to keep signing in to the organization.

**2. Prepare users of other apps.** After the change, `ant auth login` stops working for them, and they can't sign in to Claude Desktop with a Console account. Have them use an API key with `ant` and set up Claude Desktop with an API key.

**3. Turn off the setting.** On the Security page, turn off **Allow signing in to apps without an API key**.

**4. Explain the new login choice.** At `/login`, developers pick **Create an API key**; in VS Code, they pick the option that creates an API key. Picking **Sign in with your Console account** fails, possibly with this message:

```
This organization doesn't allow signing in without an API key. Use an API key, or ask an admin.
```

**5. Move existing keyless sign-ins.** Most of them end within eight hours, although some last longer. To switch someone sooner, have them run `/logout`, or `ant auth logout` when `ant auth login` created the sign-in. They then run `/login` and choose **Create an API key**.